**Claude Sonnet 3.5 and the Claude Platform in mid-2024**

Claude Sonnet 3.5 was released on June 20, 2024, on three platforms at once: the Claude API, Amazon Bedrock, and Vertex AI. Three weeks earlier, on May 30, 2024, tool use had left beta on those same three platforms, and developers could use it without sending a beta header.

The model's output length went through a short beta. A beta header is a request header that opts a call into a feature still in beta. Starting July 15, 2024, a developer who wanted up to 8,192 output tokens from Claude Sonnet 3.5 sent `anthropic-beta: max-tokens-3-5-sonnet-2024-07-15`. About five weeks later, on August 19, 2024, outputs of that length moved out of beta and the header stopped being necessary.

While Claude Sonnet 3.5 was gaining capabilities, the oldest models were being phased out in two steps. The deprecation announcement for the Claude 1 models came on September 4, 2024. Retirement followed roughly two months afterward, on November 6, 2024, and covered the Instant models as well as Claude 1.

| Date | Event |
|---|---|
| May 30, 2024 | Tool use out of beta |
| June 20, 2024 | Claude Sonnet 3.5 available |
| July 15, 2024 | 8,192-token outputs on Claude Sonnet 3.5 with a beta header |
| August 19, 2024 | Header no longer required |
| September 4, 2024 | Claude 1 deprecation announced |
| November 6, 2024 | Claude 1 and Instant retired |